Anthropic's usage policy applies in full to Claude's voice mode, the feature that lets people hold spoken conversations with Claude on Claude Mobile, Claude Desktop, and the web. Every standard system for detecting model misuse and enforcing the policy stays active and monitors voice interactions. This full policy compliance is one of several safeguards built into voice mode, alongside the limited choice of preset voices.